**Q: I know the basic format for a Claude Code plugin agent's `description`. What separates a good one from one that merely fits the template?**

The `description` field defines when Claude should trigger the agent, and the agent-development skill in Anthropic's plugin-dev toolkit lists best practices for it. A good description names 2-4 trigger scenarios in its prose summary. It covers proactive triggering, where the assistant invokes the agent itself, as well as reactive triggering, where the user requests it. It accounts for different phrasings of the same intent. It is also specific about when not to use the agent.

The skill keeps detailed scenarios out of this field and places them in the agent body under "When to invoke", as a bullet list of prose descriptions.